**For `issuer` in `inferenceGatewayOidc`, I paste the full `.well-known/openid-configuration` link, right? And what if I'd rather give endpoints directly?**

Leave that suffix off. In Claude Desktop on 3P (third-party deployments), `issuer` is an HTTPS issuer that supports OIDC (OpenID Connect) discovery, entered as the discovery URL minus `/.well-known/openid-configuration`. Check the `issuer` value inside the discovery document: if it ends with a slash, end yours with a slash as well.

The alternative is to skip `issuer` and set two HTTPS endpoints, which are used as a pair when no issuer is set:

```json
{
  "inferenceGatewayOidc": {
    "clientId": "<client-id>",
    "authorizationUrl": "https://idp.example.com/authorize",
    "tokenUrl": "https://idp.example.com/token"
  }
}
```

The key is deprecated in favor of `inferenceIdpOidc` but keeps working, with no end date.